**The final message goes missing through a custom launcher**

Anya starts Claude Code inside a container and relays its output back to her app through a wrapper that she wrote. The wrapper trims trailing whitespace from what it forwards. After an upgrade, the last piece of output from each run vanished.

Her wrapper is a custom `spawnClaudeCodeProcess` in the Claude Agent SDK for TypeScript, which replaces the way the Claude Code process is launched. Version 0.3.347 changed the SDK to ignore a last line of Claude Code's output that has no newline. A custom `spawnClaudeCodeProcess` must therefore end every line with one.

Anya removes the trimming and checks that each line she forwards, including the final one, ends in a newline character. She adds a test that fails when the relayed output ends without a newline, since such a line is ignored from 0.3.347 on.